Tier assignment on the Claude API happens as Anthropic handles each request. The request goes to Priority Tier, the tier prioritized over all other traffic, when the organization has sufficient Priority Tier capacity in input tokens per minute and sufficient capacity in output tokens per minute. Otherwise it proceeds at standard tier, the best-effort default. Only organizations with an existing commitment have such capacity, because service tiers are legacy and commitments are no longer sold.